The ai-governance-legal plugin's `/ai-inventory` skill summarizes eight high-risk areas in Annex III of the EU AI Act: (1) biometric identification and categorization, (2) critical infrastructure, (3) education and vocational training, (4) employment, worker management and access to self-employment, (5) essential private and public services, (6) law enforcement, (7) migration, asylum and border control, and (8) administration of justice and democratic processes. If a system matches, Claude is told to set the tier to `high_risk` and note the Annex III area and subsection. The list is tagged `[verify against current AI Act text — Annex III]`.